**Our team just updated Claude Code. I assume Code Mode is now on for everyone and is a stable feature we can count on?**

Neither assumption holds. Code Mode, the Claude Code feature in which Claude writes JavaScript to call tools and reads back only what it needs, is off by default. Updating doesn't switch it on, because it is an opt-in. It is also experimental: Anthropic announced it as a beta on November 12, 2026, and said that it may change or be removed in any release. If your team enables it, keep in mind that a later version of Claude Code could behave differently or drop the feature.